**Model swap under a dated prompt: what it can get wrong**

A model swap under a dated prompt replaces the Claude model while leaving old prompt content untouched. Newer models follow legacy scaffolding, meaning instructions written for earlier models, more literally than their predecessors did. The comparison can consequently rank models in the wrong order, and cost can even increase. One measured migration illustrates the effect: with a heavily dated, extended prompt in place, upgrading the model alone barely moved accuracy.